Priya's research assistant, written in TypeScript with the Claude Agent SDK, relies on a slow local MCP (Model Context Protocol) server. She has been sending a throwaway first prompt to give the server time to come up.

She can control the first-turn wait directly with the `CLAUDE_CODE_MCP_STARTUP_WAIT_MS` environment variable, set in the `env` option:

```typescript
env: { CLAUDE_CODE_MCP_STARTUP_WAIT_MS: "5000" }
```

With this value, the first turn waits up to 5,000 milliseconds for stdio, HTTP, and SSE servers that are still connecting, wherever she configured them. A smaller number shortens the wait, and `0` skips it. The variable requires Claude Code v2.1.274 or later. It doesn't remove three waits: up to `MCP_TIMEOUT` for a `permissionPromptToolName` server, up to `MCP_TIMEOUT` per connect attempt for an in-process SDK server, and at least up to 2 seconds for a named server, such as one listed in `allowedTools`.